Bringing back a community skill that was switched off through the hub takes a repeat of the command that disabled it, given the identical skill name. The skill-manager workflow notices the skill's disabled state and reverses the earlier rename. For users of legal-builder-hub, the community skills plugin in Anthropic's claude-for-legal repository on GitHub, both disabling and re-enabling therefore go through this one command:

```
/disable [skill name]
```